If you never name a project, Terraform runs for Claude Managed Agents on Amazon Bedrock act in the Amazon Bedrock project called `default`. A team that keeps its agents in a different project has to say so in the Anthropic Terraform provider block. Copy that project's ID, which starts with `proj_` and looks like `proj_01AbCdEf23GhIj`, and assign it to `workspace_id` next to `platform = "bedrock"`. Check the value yourself, since the project's existence goes unchecked by the provider.